Every Friday, a newsletter editor spends the morning opening search tabs about AI agents and condensing them into a paragraph with links. He knows some Python and would like a short program to produce the first draft.

A minimal research agent in the Python Claude Agent SDK does this. He gives Claude the built-in `WebSearch` tool and loops asynchronously over the messages that the `query()` function yields, here in a notebook cell:

```python
from claude_agent_sdk import ClaudeAgentOptions, query

messages = []
async for msg in query(
    prompt="Research the latest trends in AI agents and give me a brief summary with citation links.",
    options=ClaudeAgentOptions(model="claude-opus-5-5", allowed_tools=["WebSearch"], setting_sources=[]),
):
    messages.append(msg)
```

He writes no search logic. The agent, running `claude-opus-5-5`, decides when to search, which queries to run and how to synthesize the results. `allowed_tools` lets it search without approval, and `setting_sources=[]` stops his Claude Code settings from loading.